A user connecting an MCP client sees a consent page showing the `client_name` from the client's metadata. Approval delivers an authorization code through the `redirect_uri`, and the client trades it for an access token while again presenting its URL identifier, such as `client_id=https://app.example.com/oauth/client-metadata.json`. The token then accompanies its requests to the MCP server. This sequence follows successful validation by the authorization server in the Client ID Metadata Documents flow of the Model Context Protocol (MCP), version 2026-07-28.